A developer of hiking-trail map software starts a terminal session from his in-laws' house, signed in to Claude Code with his company Claude account. Each prompt fails with a 403 API error:

```
Your IP address isn't in this organization's allowed range.
```

Oddly, the automated Claude Code run that he tied to GitHub events fired an hour ago.

His employer's Claude Enterprise organization uses IP allowlisting (beta), which permits access only from listed IP ranges. Claude Code is covered when users sign in with their Claude account, so his session stays blocked until he connects through a listed network. Claude Code cloud scheduled tasks behave differently: a blocked user's tasks keep starting runs on schedule or on GitHub events, with no time limit. From outside the list, he can't open or change those tasks in the Claude apps.